Two drafts of a speed report sit on the desk of a developer whose language-tutoring app uses the Claude API. One lists only the changes that worked. The other catalogs every tweak anyone mentioned in a meeting. His team has to decide what to ship on Friday, and neither draft helps.

Both drafts show a failure mode of Claude API latency reporting. The first hides what wasn't tried, so readers may assume every option was tested. The second pads the list with items that don't matter, burying the ones that do.

A useful report covers the handful of things that bear on the decision and says plainly what is untested. He can list the options looked at with what happened to each, tag every change *measured* (timed and checked on the quality eval), *proposed*, or *quality not checked* (timed at most), and finish with what's left and the next step.